Missing model-backed security reviews in Claude Code on Amazon Bedrock, Google Cloud's Agent Platform, or another third-party provider can come from two causes: a Python older than 3.10, or a failed install of the Claude Agent SDK. Those reviews belong to the security-guidance plugin and cannot run on such providers without the SDK. Under first-party authentication, the same conditions cost less: the commit review drops from agentic to single-shot. A notice appears once if the Python version is to blame.